**Q: asset-comps (anthropics/life-sciences): how is the map structured for biomarker-driven oncology versus a rare disease?**

Those two cases get different frameworks in the synthesis phase, which writes the competitive map for a drug asset. Oncology with biomarkers is organized by patient segment, with categories such as EGFR-mutant, ALK-positive or KRAS G12C, because competition occurs within segments. A rare disease with multiple approaches is organized by mechanism class, with categories such as small molecule, mAb (monoclonal antibody) and gene therapy, so that the approaches can be compared against the same endpoint. The third framework, line of therapy, is meant for chronic diseases with escalation.